A marketing analyst asks Claude Code to fetch a large customer export through a database MCP server. Instead of rows, the conversation shows a short message with a file path, and she worries the data was lost. It wasn't. When a successful MCP tool result with no image content exceeds the token limit, Claude Code saves it to a file and replaces it in the conversation with a message naming the path. Claude reads the file when it needs the content, which keeps the result from overwhelming the conversation context.

The file goes in the session's `tool-results` directory under `~/.claude/projects/`. The token limit defaults to 25,000 and is adjustable with the `MAX_MCP_OUTPUT_TOKENS` environment variable, set in the shell before starting Claude Code. She can simply continue asking questions about the export.